Ngozi, the only platform engineer at a small publisher, had typed a short nickname for her Google Cloud provider into the admin console. Google rejected Claude's token exchange, and her attribute condition looked correct.

Claude Tag's federated agent access depends on three more values lining up:

* **Issuer:** the workload identity provider's issuer is `https://identity.anthropic.com/agents`.
* **Attribute mapping:** `google.subject` is set to `assertion.sub`. If her condition or grants use `attribute.org`, it is also set to `assertion.tenant`.
* **Audience:** the **Workload identity provider** value entered in the console is the provider's full resource name.

The last item is Ngozi's mistake. The full resource name is the token's audience, so that is the value the **Workload identity provider** field needs.